**From 32,000 to 128,000 output tokens**

Two numbers describe how a long reply carries on when the model is one that Claude Code does not recognize. The first, 32,000 output tokens, is the point at which the reply is cut. The second, 128,000, is the limit under which it then continues. That continuation behavior was one of the improvements in Claude Code version 2.1.327.